Looking for a profile's `country`, `reference_id` or `onboarded_at` value in the sample output of the Claude API's beta List User Profiles endpoint (`GET /v1/user_profiles`)? They are not top-level fields. Together with `account_status`, `email_hash`, `entity_type` and `name_hash`, they sit inside `external_user_details`. The `cyber` and `efs` entries are grouped in a different object, `programs`:

```json
"programs": {
  "cyber": {
    "requirements": null,
    "status": "active",
    "tiers": {}
  },
  "efs": null
}
```